**Design note: incremental sync of Claude Academy enrollments**

*Goal.* Keep a local table of Academy Enrollments (each one member's progress in one Claude Academy course) current without downloading everything on each run. The data comes from the Claude API's beta endpoint `GET /v1/organizations/academy/enrollments`, which serves Claude Enterprise organizations without HIPAA readiness enabled and does not serve Claude Platform (Claude Console) organizations.

*Change marker.* The sync keys on `updated_at`. This RFC 3339 timestamp is the latest of three moments: when Claude Academy recorded the enrollment, when `status` or `badge_issued_at` last changed, and when the member moved the enrollment to this organization. New enrollments, progress, badges and moved-in records therefore all show up through one field.

*Query.* Four filters act on that field: `updated_at[gt]`, `updated_at[gte]`, `updated_at[lt]` and `updated_at[lte]`. They take RFC 3339 timestamps and can be combined into a window. They need `order_by=updated_at` alongside them, which must be set explicitly since the default sort field is `created_at`. The sync also sets `order=asc` in place of the default `desc` (newest first), so older changes arrive first. Equal timestamps are ordered by `id`.

```bash
curl -g 'https://api.anthropic.com/v1/organizations/academy/enrollments?order_by=updated_at&order=asc&updated_at[gte]=2026-12-08T00:00:00Z' \
    -H 'anthropic-version: 2026-10-21' \
    -H "Authorization: Bearer $ANTHROPIC_API_KEY"
```

*Overlap.* The `[gte]` and `[gt]` filters also return enrollments updated slightly before the given timestamp. Consecutive runs can deliver the same record twice, so the table upserts on `id` rather than appending.

*Removals.* An enrollment can drop out of the list without notice, for example when the member leaves the organization or deletes their Claude Academy data. An update-time filter returns only records still in the list, so the design adds a periodic unfiltered listing and removes local rows whose `id` no longer appears.